A research director at an asset manager is designing a way to grade AI-written company analyses. Checking only the final figure feels thin, and she wants to know how much detail a serious grading scheme involves.

Rogo's BigFinance Bench, described in Anthropic's article "How to evaluate new models," gives her a reference point. The benchmark holds 928 open-ended finance research tasks. Across it, Rogo developed 15,656 individual grading criteria, authored by 52 finance professionals and independently audited by 12 senior reviewers. Each task has an average of 17 weighted criteria. They assess the quality of the underlying research, the application of financial concepts, and the rigor of the analysis, rather than simply the accuracy of the final answer. Her own scheme could borrow that structure: practitioners write weighted criteria, and separate senior people audit them.